**Does a failed turn remove a Claude Code goal?**

The answer depends on the error. If it is one that only you can fix, Claude Code clears the completion condition you set with `/goal`; after any other failure, the goal stays in place. In the first case, repair the problem and re-enter `/goal <condition>`. You can recognize that case by its warning, which names the cause, finishes with `Run /goal again to continue`, and begins with `Goal cleared after an unrecoverable error`.